**Artifacts are deleted with the chats that contain them**

Artifacts inside a Claude conversation do not outlast it when the conversation expires, and the deletion of expired chats covers those located within projects as well. None of this data can be recovered afterward. The behavior applies to Claude Enterprise organizations using custom data retention controls, at the point when chats reach the end of their retention period. Where a project retention period is set, it overrides the one for chats.